**Do I need three separate requests to reset an agent's description, a metadata key, and its workflows setting?**

One request covers all three. With the Python SDK for Claude Managed Agents (beta):

```python
cleared_agent = client.beta.agents.update(
    agent.id,
    description=None,
    metadata={"team": None},
    multiagent={"type": "multiagent_20261001", "workflows": None},
)

print(f"Description: {cleared_agent.description}")
```

Each `None` acts according to where it sits. On `description`, it clears the text. Inside `metadata`, it deletes the `team` key and leaves other keys in place. Inside `multiagent`, it resets `workflows` to its default, which turns dynamic workflows on rather than off. The call omits `version`, so it applies whatever the agent's current version is.